"Verify" adds a check mark to the GitHub link on a Claude profile. Click "Verify" and sign in to GitHub to get it. The check mark lasts 90 days, and then you can verify again. Changing or removing the GitHub link removes the check mark. Claude profiles are in beta on Ultra plans, and adding or changing profile links requires a paid plan.